**How to design a first version of a CI service, following Sachin Malhotra's advice**

These steps collect the recommendations that Sachin Malhotra published on September 14, 2026, after Anthropic patched its test impact analysis service three times and then redesigned it. That service chooses which tests run on each code change in continuous integration (CI). A "v0 design" is the first architecture a service is given.

1. **Set the load assumption.** Plan on the architecture being at a 25x load within two quarters. Malhotra says this holds whether the team builds or buys.
2. **Size the v0 design above the visible need.** He says teams can now start to account for 10-20x the perceived scale, on the condition that the budget allows for it. In his view, over-engineering as a concept is "starting to slightly fade away, or at least the bar is moving much higher."
3. **Keep state out of the process from the start.** Anthropic's own v0 ran as a single process because keeping a running history per test required a single writer, and that design prevented horizontal sharding.
4. **Be wary of a single instance.** Malhotra would avoid running any critical service as one instance unless the team can measure it and any canary changes. His reason is that CI is evolving too quickly to proceed any other way.
5. **Add instrumentation for Claude.** He recommends instrumenting services so that they act as Claude's "eyes and ears." According to Malhotra, this lets Claude hill-climb and fix problems incrementally much better and faster than the engineers could manually.
6. **Check that the counts match.** The measurement he singles out is that the number of CI jobs coming in equals the number going out.